**A setup check, with no accuracy claim for other targets**

No accuracy estimate for other protein targets can be drawn from a passing run on human PD-L1 in the binder design guide from anthropics/life-sciences. What such a run does establish is that the user's tools, the tool-calling instructions written in `TOOLS.md` and the user's reading of the rubric hold up. This is the position stated in the sample README of the binder-gauntlet skill, which also calls PD-L1 an easy target for structure-based design.